Film crews have department heads, so the developer of a production-budgeting app modeled the agents the same way: a producer agent on top, a camera-department agent below it, and that agent's own helpers for lenses and lighting. Creating the producer failed with a 400 validation error.

Claude Managed Agents (beta) allows only one level of delegation. An agent named in a `predefined_agents` list, whether under `subagents` or under `workflows`, can't have `multiagent` set on its own definition. Both create and update requests that reference such an agent are rejected.

Flatten the structure instead. List the lens and lighting agents directly in the producer's `subagents.predefined_agents`. If the camera-department agent is still useful, list a definition of it that has no `multiagent` block. These lists belong to the `multiagent_20261001` type, which is not available on Amazon Bedrock.